**Is the content of a review item a byte-for-byte copy of the call? The system prompt on a Claude Code message looks wrong.**

It isn't an exact copy. In the Claude API's beta Compliance API, `GET /v1/compliance/review/items/{item_id}` returns `details` of type `message`, whose `content` of type `create_message` has two parts: `request`, the `POST /v1/messages` body, and `response`, the model's `Message`. Thinking blocks and unpublished fields are left out of both.

What you noticed is expected: for a user's message from an Anthropic app such as Claude Code, `system` is a placeholder. Also be ready for `response` to be null, which happens when no response was stored, for example because the client disconnected.